# Maintenance plan: restarting a collector that receives Claude API spans

This plan covers a short outage of an OpenTelemetry Collector that serves as a Claude API *destination*, the OTLP endpoint to which the API delivers spans.

**Before.** Tell trace users to expect possible gaps. The export is best effort: a span may be lost ahead of delivery, and the API has no means of sending a lost span again.

**During.** Have the load balancer answer `503` promptly. A `5xx`, `408` or `429` response is retried later, as are timeouts, invalid addresses, and connection, TLS or DNS failures. Retries are limited in number, so keep the window short. Other failures get no retry.

**Warm-up.** Route traffic back only when the collector is quick again. Each request allows 5 seconds for the TLS handshake and 5 seconds for response headers, and a delivery times out at 10 seconds overall, resend included.

**After.** Read the **Delivery** column at platform.claude.com/settings/opentelemetry, allowing for up to a minute of lag.

| State | Meaning | Action |
| --- | --- | --- |
| **Healthy** | Last delivery succeeded | Close the window |
| **Failing** | Last delivery failed | Hover for the error |
| **No data** | No delivery tried yet | Send a request in a covered workspace |
| **Disabled** | No spans are received | Hover for the reason |

**If it shows Disabled.** Fix the cause first. With the **Workspace** filter on **All**, click the destination, check it with **Send test**, and click **Enable**. **Failing** and the earlier error may remain visible until another delivery occurs.